To extend a Skills Cookbook notebook with new material, a contributor models it on the introductory notebook, `01_skills_introduction.ipynb`, and includes a setup cell containing imports and beta headers. The new part then demonstrates the API call, how the response is handled and how the file is downloaded, along with examples of error handling. The work ends with an update to the `docs/skills_cookbook_plan.md` checklist. This procedure for adding a notebook section is set out in skills/CLAUDE.md in the claude-cookbooks repository.